**We're preparing a deck for a small restaurant and I like the look of Golden Hour in the theme-factory skill. What sort of projects is it actually meant for?**

A restaurant deck fits, since restaurant presentations are the first use named for it. The Golden Hour theme, part of the theme-factory skill in Anthropic's anthropics/skills repository, has a "Best Used For" list with five entries: restaurant presentations, hospitality brands, fall campaigns, cozy lifestyle content and artisan products. Its file, `skills/theme-factory/themes/golden-hour.md`, describes the palette as rich, warm and autumnal, creating an inviting and sophisticated atmosphere. The colors are Mustard Yellow, Terracotta, Warm Beige and Chocolate Brown, paired with FreeSans Bold headers and FreeSans body text.